**Q: How does Claude for Manufacturing's quote-build skill decide whether we can hit the customer's requested date?**

It reads the plant's planning export and answers whether the date is achievable given work already committed, plus material and outside-processing lead time. The job's work content is setup plus run hours by work center, taken from each operation's winning rung, meaning the level of the skill's hours ladder (routing, closed-job actuals, confirmed design, first principles) that supplied those hours. The check names that basis.

If the date cannot be met, Claude is told to say so and give the earliest date that can. When there is no planning export, the quote carries a stated lead time with an explicit "not checked against shop load" caveat, never a silent omission.